Professor Joseph Powell of the Garvan Institute of Medical Research said in Anthropic's customer Q&A that analysis of his team's genomic data on individual cells had identified "the specific mechanisms by which about 40% of all disease genetic factors act at the level of individual cells." He added a qualification about therapies: in some cases treatments already on the market address some of those mechanisms, but in the vast majority of cases no such treatment exists.